**Why aren't audit logs encrypted with our CMEK key? That looks like a gap.**

It's deliberate. Under customer-managed encryption keys (CMEK) on Claude Platform, three kinds of data are kept under Anthropic's key: the Activity Feed, audit logs, and telemetry network traffic such as OpenTelemetry. The reason is so that you can maintain compliance even if your key can't be used. Because these records are encrypted with Anthropic's key, they don't depend on your own key being usable. When you map out which data your key protects, put all three on Anthropic's side.